To keep the Bash commands Claude runs in Claude Code isolated from your filesystem and network, use the sandbox, which runs on macOS, Linux, and WSL2. It is off until you ask for it, because `sandbox.enabled` is `false` when nothing is configured. All of the configuration lives under the `sandbox` key, valid in any settings file. Set `enabled` first, and afterwards adjust the reach of sandboxed commands, tighter or looser, through the `filesystem`, `network`, and `credentials` sub-objects.